**Q: I keep hearing about having Claude sort requests before answering them. What kinds of products is that actually good for? I'm mulling over a support bot, if that matters.**

A support bot is a good match. The pattern is called a routing workflow: an initial Claude call categorizes the request, and the input then goes to one pipeline specialized for that category. It is especially valuable for customer service bots and for content generation tools, such as an app that writes video scripts in different genres. More generally, it suits any Claude application where the right response depends heavily on understanding what type of request is being made.